**Q:** I assumed a generated file's bytes would be embedded in the Messages API response. I'm scanning the text blocks in Go and finding no file data. What am I missing?

**A:** The result blocks list generated files by id, and fetching them is a second call. Whether the file came from plain code execution or from an Agent Skill, the Anthropic Go SDK flow has two steps. First, collect each `output.FileID` from `b.Content.Content` in the result blocks:

```go
case anthropic.BashCodeExecutionToolResultBlock:
    if b.Content.Type == "bash_code_execution_result" {
        for _, output := range b.Content.Content {
            fileIDs = append(fileIDs, output.FileID)
        }
    }
```

Do the same for `anthropic.CodeExecutionToolResultBlock`. Second, download every id:

```go
for _, id := range fileIDs {
    file, err := client.Files.Download(ctx, id, anthropic.FileDownloadParams{})
    // check err, then read file.Body
}
```

Each `file` is an `*http.Response`.